"Auto-creating the payroll record" is one of the failure modes listed by the hiring-screener skill in Anthropic's small-business plugin. The skill's bad example is pushing a new hire to Gusto as part of the onboarding checklist. It instructs Claude to follow a different order: show the exact values that would go into the record, confirm each one with the business owner, and hand off only after that. The values it singles out are pay rate, classification and start date, because they have legal and tax consequences.